`limit` is an optional numeric query parameter of List Session Threads (`GET /anthropic/v1/sessions/{session_id}/threads`) in the Claude API's beta Managed Agents API on Amazon Bedrock. It sets the maximum number of results on one page and accepts values from 1 to 1000, in int32 format. Its default is not fixed, so omitting it gives no guaranteed page size. A caller that needs a known page size should send the field, as in this request for at most 100 threads:

```
GET /anthropic/v1/sessions/{session_id}/threads?limit=100
```